Rohan, a graduate student in development economics, is planning a thesis that touches on jobs, universities and public health in India. Before he commits to a data connection for his AI assistant, he wants to know whether a single one spans all three subjects.

MoSPI, a listing in the Claude marketplace, covers them. MoSPI's MCP server, the component that links AI assistants to the data, connects them to Indian national datasets on GDP, inflation, employment, industrial production, higher education, health, energy, environment, trade, "and more." Rohan's three subjects match employment, higher education and health on that list. If his thesis later turns to prices or output, inflation and GDP are named there as well. The closing "and more" tells him that the nine named topics are not the full range. He can add MoSPI from its marketplace page with "Add to Claude."